A cost plan for Claude traffic routed through Vertex AI might depend on a feature the team has used elsewhere. Before the plan counts on it, someone confirms in up-to-date documentation that the feature is offered on that platform today. The same confirmation is needed for Amazon Bedrock and Microsoft Foundry, because offerings shift from one release to the next. What is being checked is per-platform feature availability, one of the details a Claude API cost profile never takes for granted.